Legal research and practical guidance are the jobs of Westlaw and Practical Law, while CoCounsel Legal serves as a professional-grade legal AI platform. All three come from one global content and technology company, whose history runs back more than 175 years and whose AI work, according to an Anthropic article of July 8, 2026, covers legal, tax, accounting, compliance and other high-stakes professional workflows. That company is Thomson Reuters.